**I only have the MCP server's URL, not its card's URL. Can I still import from a Server Card?**

You can. In the MCP Inspector web client (2.21.0 or later), choose **Add Servers → Import from Server Card…**. The dialog has a single input, labelled **Card URL, MCP server URL, or domain**, so paste the server URL there and press **Fetch**.

The Inspector first fetches whatever URL you gave as though it were a Server Card, the JSON document describing a remote MCP server. If the response isn't a card, it tries the reserved location `<url>/server-card` once. The validation results then tell you which of the two URLs answered. This fallback belongs to **Fetch** only: the **Check** action on the same button tests the URL exactly as typed.